A network-configuration advisor reads an "allow second model" value from a config service at startup and caches it in each server. After a deploy, two servers hold a stale copy. Their Claude API requests stop being retried on another model when declined, and nothing in the logs complains.

The behavior at stake is refusal fallback: when a safety classifier declines a request (`stop_reason` is `refusal`), the same request goes to another model, which can usually answer. A shared flag or cached setting is a weak place to control it, since the value can drift and leave a request uncovered with no error. The refusal itself is quiet too, because its HTTP status is 200. Set fallback on the request itself, so each call carries its own instruction and doesn't depend on state stored somewhere else in the fleet.